Travis Bryant, who runs US mid-market go-to-market at Anthropic, describes his work as spanning three cadences, and he uses Claude Cowork for each of them. The daily cadence is customer call prep. The weekly one is the forecast rollup sent to Anthropic's sales leadership. The quarterly one is territory and prospect-list work across his full 4,000-account book. By his account, each is a lot of work alone, and doing all three well used to be impossible.